Someone who is not a lawyer and adopts, files or invests in a trademark on the strength of a triage alone faces legal consequences, including being sued for infringement over a mark that "passed" the check. That warning comes from the non-lawyer gate in `/ip-legal:clearance`, the first-pass trademark clearance skill in the ip-legal plugin of Anthropic's claude-for-legal repository. The gate applies when the Role listed under `## Who's using this` is Non-lawyer, which Claude is instructed to read before issuing anything. Such users are told the result is a research triage, not legal advice, and that evaluation by a registered trademark attorney must come first.